**We never turned on US-only inference. Where do our Claude requests get processed?**

With that setting off, your Claude Enterprise organization's inference, meaning the model processing that produces Claude's responses, may be routed to servers in regions other than the United States. That routing exists for speed and availability. So an organization with the setting off shouldn't assume that its requests are always processed in the US.

To keep all inference on US servers, turn on US-only inference, which is available on usage-based Enterprise plans. One exception applies: organizations that previously opted out of global routing, or whose contract has US-only inference requirements, already have the setting on, and it can't be changed.